**Which beta do I turn on so Claude can think in between tool calls when I use adaptive thinking?**

None. Thinking between tool calls is called interleaved thinking, and adaptive thinking (`thinking.type` set to `"adaptive"`) includes it without any beta, so it is always possible in that mode.

You may be recalling how extended thinking worked. With `"enabled"` and `budget_tokens`, thinking between tool calls needed a beta and was available only on certain models. If an older Claude API request still lists `interleaved-thinking-2025-05-14` among its betas, delete that entry as part of the migration, for instance when converting a Claude Opus 4.6 or Claude Sonnet 4.6 call from a budget to adaptive thinking.